**Moving preview code from Ruby to TypeScript**

*Our Ruby service renders live previews for Claude Managed Agents, and we're rewriting it in TypeScript. Will the SDK helper cover the same ground?*

It covers part of it. Event deltas, in the Managed Agents beta, name both the event they extend and the content block within it. Each SDK's accumulator helper handles the content-block `index` bookkeeping (`Index` in C# and Go), so you won't write that in either language.

The event side differs. Ruby's helper, like the Go, Java, and C# helpers, also keys the accumulating preview by the event's `id` (`ID` in C# and Go). TypeScript's helper doesn't, and neither do the Python and PHP helpers. Your rewrite therefore needs its own map keyed by event `id`, and each delta must be folded into the entry for its `id`.